Mei maintains a nightly job that loads remote session transcripts into a warehouse. Her validator holds a fixed list of allowed values for each permission field and rejects a whole transcript when it meets anything else.

That design is too strict for the Compliance API's "Retrieve remote session messages" endpoint (`GET /v1/compliance/apps/sessions/remote/{claude_remote_session_id}/messages`). In a Control block, the content block with `type: "control"` that records events such as permission requests and answers, more values may be added to seven fields: `subtype`, `decided_by`, `scope`, `reason`, `approval_basis`, `caller_permission_mode` and `code`.

The listed `subtype` values are `permission_request`, `permission_response`, `remote_tool_call` and `remote_tool_result`. A block with any other `subtype` can have further fields as well. Mei's loader should keep such a block rather than treat it as an error, and should accept unfamiliar values in all seven fields.